Skills, as Anthropic defines them in the anthropics/skills README, are "folders of instructions, scripts, and resources that Claude loads dynamically to improve performance on specialized tasks." They teach Claude how to complete a specific task in a repeatable way. The README offers three illustrations: creating documents that follow a company's brand guidelines, analyzing data with an organization's specific workflows, and automating personal tasks.